You archived a session, rolled back self-hosted Claude Managed Agents on Docker Compose, and left automatic file deletion disabled. Is that session's volume safe through the next upgrade? It isn't. Upgrading again removes the volume of any session that was archived, deleted, or lost in a restore, whether or not idle cleanup, the feature that deletes idle sessions' `/workspace` files, is off. A copy made before the upgrade is what preserves those files.